**Q: When did the Artifacts row in Claude's sidebar turn into something else?**

The Claude changelog announced the change on December 14, 2026, in an entry titled "Your library is now available." With that update, the sidebar row that had been labeled Artifacts became Your library, a single place that holds both chats and artifacts. The change applied to the Free, Pro, Max, and Ultra plans, on the web and in Claude Desktop. The changelog filed the entry under the Claude product, the Artifacts feature, and the Individual account type.